Namespaces, Roles and a ClusterRoleBinding all get created during a Kubernetes install of self-hosted Claude Managed Agents, which is why the person installing needs cluster-admin rights or something equivalent. That person's workstation needs five tools: the `ant` CLI, `openssl`, `docker buildx`, `kubectl` and `helm`. The cluster must be able to connect to a database running PostgreSQL version 16 or newer and to pull images from your registry. For its model calls, the server takes a Claude API key unless you set up another inference provider.